Seeing which pull requests and which committed code were written with Claude Code's help is possible from one dashboard, which also displays how a team uses the tool and the productivity gains it gets. Anthropic names this feature contribution metrics. It is in beta and appears on the Claude Code for Enterprise page among the tools for deploying and managing Claude Code across an organization.